Hannah maintains an internal asset register for a university's Claude Enterprise organization. A colleague has pasted a mix of identifiers into one column, and she needs to tell which rows refer to the collections that hold Plugins.

The prefix answers it. List Plugin Marketplaces, the Claude Plugins API endpoint at `GET /v1/organizations/plugin_marketplaces`, gives every plugin marketplace an `id` that begins with `marketplace_`:

```json
"id": "marketplace_01HxQ3v9KpZ2mTn8RwLc4Ys7"
```

Hannah can filter the column on that prefix and compare the matches with the `id` values in the response's `data` array. Values prefixed `org_` identify organizations instead. The Plugins API is available to Claude Enterprise organizations only; it is not offered to Claude Platform (Claude Console) organizations or to organizations with HIPAA readiness enabled.